**Question:** Audit versus measurement: why do both for a Claude app's prompt? Seems redundant.

**Answer:** They answer separate questions. A prompt audit is a review of the text that tells you what is wrong with it. Only a measurement, meaning eval runs with cost recorded, tells you what those flaws cost. A prompt can be dated and full of ritual while the spend comes from somewhere else. In one measured agent case, an opener that audited as an obvious savings opportunity was cleaned up and saved nothing, because per-run cost was bound by turn count and context growth. So when you are cutting Claude API costs, treat a badly written prompt as a hypothesis to test, and do not take it as evidence of where the money goes.